# How to read why a Claude Managed Agents deployment is paused in Terraform

A deployment in Claude Managed Agents is a configured instance of an agent, and its computed `status` is either `active` or `paused`. The `anthropic_beta_deployment` data source of the Anthropic Terraform provider (public beta) reports the cause of a pause in its read-only `paused_reason` attribute.

**1. Look up the deployment and expose both attributes.**

```hcl
variable "deployment_id" {
  type = string
}

data "anthropic_beta_deployment" "example" {
  deployment_id = var.deployment_id
}

output "status" {
  value = data.anthropic_beta_deployment.example.status
}

output "paused_reason" {
  value = data.anthropic_beta_deployment.example.paused_reason
}
```

**2. Check `status` first.** The value of `paused_reason` is non-null exactly when `status` is `paused`, and it is null in every other case.

**3. Look at the two variants.** They are `error` and `manual`. The `manual` variant lists no attributes of its own. The `error` variant contains a second attribute named `error`, so the failed run's error is found at `paused_reason.error.error`.

**4. Identify the error variant.** There are 14: `agent_archived_error`, `environment_archived_error`, `environment_not_found_error`, `file_not_found_error`, `mcp_egress_blocked_error`, `memory_store_archived_error`, `organization_disabled_error`, `self_hosted_resources_unsupported_error`, `session_resource_not_found_error`, `skill_not_found_error`, `unknown_error`, `vault_archived_error`, `vault_not_found_error` and `workspace_archived_error`.

**5. Stop at that level.** The documented schema lists no nested attributes for any of the 14 variants, so it gives no deeper field to reference under `agent_archived_error`, `unknown_error` or the others.